**Q: Pressmaster's "Twin": what is it?**

The Twin is Pressmaster's name for its personalized knowledge model of an individual user. Pressmaster, a startup that uses Claude to produce thought leadership content, places the Twin at the center of its product. The model builds up over time from interviews, voice recordings, uploaded materials and every interaction the user has with the platform. Claude reasons across the Twin to produce content that matches not just the user's facts but their specific angle on those facts. In Anthropic's case study, Pressmaster described using Claude Sonnet 4.6 for the bulk of content generation and reasoning and Claude Opus 4.6 for heavier reasoning tasks.